**Q: Which call gives me all the past conversations for a project, and do I have to sort them myself to get recent ones on top?**

Use `list_sessions()` from the Python Claude Agent SDK (`claude-agent-sdk` v0.1.51 or later). It scans the project's transcript directory and returns metadata for each session, already sorted newest first, so no extra sorting is needed for that order.

```python
from claude_agent_sdk import list_sessions

sessions = list_sessions(directory=DEMO_DIR)
```

Here `DEMO_DIR` is the project directory, the same path you passed as `cwd` in `ClaudeAgentOptions` when the conversations ran. For long histories, add `limit` and `offset` to page through the results.